**Response of Remove Federation Rule Workspace**

Remove Federation Rule Workspace, the beta Claude API endpoint that disables a workload identity federation rule for a workspace, returns three fields on success (HTTP 200). `type` is `"federation_rule_workspace_deleted"`. `federation_rule_id` is the tagged ID of the federation rule. `workspace_id` is the tagged ID of the workspace named in the delete request.

```json
{
  "federation_rule_id": "federation_rule_id",
  "type": "federation_rule_workspace_deleted",
  "workspace_id": "workspace_id"
}
```